**Is the Kahoot! plugin for Claude only for teachers?**

No. A teacher is one of three example users that the Kahoot! plugin's listing in the Claude marketplace names. The listing pictures a teacher designing formative assessments, a manager running zero-prep icebreakers, and a student creating personalized flashcards. It mentions these people while claiming that the AI-generated multiple-choice activity is tailored to the user's needs, so the examples cover teaching, the workplace and personal study.